`POST /v1/organizations/rbac_groups/{rbac_group_id}/members`, the Admin API endpoint that adds a member to a Claude Enterprise group, has three stated failure cases. It returns 404 when the user is not already a member of one of the enterprise's organizations. It returns 400 when the user is already in the group. It also returns 400 for `scim` groups, which are provisioned by the identity provider and have their membership managed there.